# Runbook: admin tooling and telemetry for self-hosted Claude Managed Agents 0.20.0

This runbook is for operators whose scripts and monitoring were built around self-hosted Claude Managed Agents 0.18.0 or earlier and now need to work with 0.20.0.

## Before the maintenance window

Search your configuration for three things: the `inference.headers` setting, exported traces, and the `OTEL_LOGS_EXPORTER` variable. If any of them is in use, check your headers and telemetry. Three outcomes are possible if you skip the check:

* The server might not start.
* The server might export its log.
* MCP calls and model calls might be rejected.

Next, find every script and runbook that calls `find-message` through the old admin CLI. That command fails on 0.20.0. Switch those scripts to `cma-server-admin`, which comes in the new release's archive.

## Update scripts that read server routes

Four read routes under `/cma-server/` need an additional beta value:

| Resource | Route under `/cma-server/` |
| --- | --- |
| Session | `sessions/{id}/sandbox` |
| Session | `sessions/{id}/egress` |
| Environment | `environments/{id}/sandbox_options` |
| Model request | `admin/model_requests/{message_id}` |

Each request to them must include `self-hosted-2026-12-01` in its `anthropic-beta` header. Set it on these calls individually and leave the client's default headers alone. If your current release is 0.17.0 or earlier, make this change after the upgrade.

## After the new release starts

1. Run each script that reads the four routes. A `400` response is the result you get when the beta value is missing.
2. Confirm that admin jobs invoke `cma-server-admin` from the 0.20.0 archive.
3. If MCP or model calls are rejected, revisit the header and telemetry check.